The alert template for a sailing-weather briefing app has slots for "reason," "affected workspaces" and "time of check." When a notice about the company's bucket arrives, the developer can't find values for them.

Storage events from organization webhooks (beta, Claude API) are deliberately read as pointers to a bucket:

```json
{
  "type": "event",
  "id": "whe_2b7e9d4c1a6f8035e2d9b6c3a0f51e84",
  "created_at": "2026-12-02T06:41:19.305127Z",
  "data": {
    "type": "external_storage.failed",
    "id": "estrg_01SDCCSbTxrXDpWc1phhtcfK",
    "organization_id": "org_011CZkZBj9RsYd3wNcHvKq6t"
  }
}
```

Both `external_storage.failed` and `external_storage.recovered` name the customer-owned storage bucket in `data.id` (prefix `estrg_`) and state neither the cause nor the workspaces. `created_at` is Anthropic's first send attempt, not when the check ran, and may include fractional seconds. For the time of the latest check that reached a result, `GET /v1/organizations/external_storage/{external_storage_id}` with `anthropic-beta: efs-2026-10-01` returns `status.last_checked_at`.